The Filesystems Working Group of the Model Context Protocol (MCP) standardizes the client and server wire format for filesystem-style operations on Resources. Host-side sandbox and local-disk semantics are out of its scope, and how a host materializes resources into a filesystem for the model stays a host concern. Authorization policy for filesystem operations is out of scope too, with one exception: the group may state where the existing MCP authorization specification applies.